**Q: The Claude Cookbook RAG guide reports an "end-to-end accuracy" number. What is actually being scored?**

In the Claude Cookbook guide "Retrieval augmented generation" (published July 2, 2024), the end-to-end evaluation runs 100 questions through the RAG pipeline. For each question, a Claude model acting as judge compares the pipeline's output, called the Generated Answer, with a reference called the Correct Answer. The recorded run used Claude 3.5 Sonnet as the judge and Claude 3 Haiku for generation. The judge returns its reasoning and a true or false verdict in XML:

```xml
<content>
<explanation>The Generated Answer is correct. ...</explanation>
<is_correct>true</is_correct>
</content>
```

A full run can take a while and may hit rate limits depending on your usage tier. Expect different absolute scores on current models.